WRTN's character chat lets users take an active part in dynamic stories instead of passively consuming web novels or comics. WRTN is a consumer AI aggregator in South Korea and Japan that uses Claude. Its CPO and co-founder, Djay Lee, described his own switch in Anthropic's case study: "Before this product, I spent 20 to 50 bucks a month for web novels and webtoons. Now I just use the character chat because it writes endless stories just for you."